`outreach-research` is the component of the Lusha plugin for Claude that builds a reusable outreach positioning brief. The brief covers four things: what the user's company sells, to which personas, with what proof, and against which competitors. The component is used when the user asks to build, review or update a positioning brief of this kind.